The `budget` argument of `client.beta.sessions.create` in the Python SDK sets a hard spend cap on a Claude Managed Agents session. It takes a `type`, which is always `"limit"`, and a `max_list_cost` object holding the amount in cents and the currency. This call caps the session at $25.00:

```python
session = client.beta.sessions.create(
    agent=AGENT_ID,
    environment_id=ENVIRONMENT_ID,
    budget={
        "type": "limit",
        "max_list_cost": {"amount": "2500", "currency": "USD"},
    },
)
```